When auth for a Zoom WebSockets integration fails only intermittently, two things are worth checking: clock skew and stale cached tokens. Related precautions are to note when the token expires, refresh it proactively, and confirm that the token response arrived as JSON with an `access_token` in it. The partner-built Zoom plugin for Claude (anthropics/knowledge-work-plugins on GitHub) groups this advice in its "WebSockets 5-Minute Preflight Runbook" under the heading "Token Sanity Checks".